**I've shipped a few agents, and getting a prototype into production is usually the slow part. How does OffDeal move so quickly?**

OffDeal's prototyping environment and its production environment run on the same SDK, the Claude Agent SDK. According to Anthropic's case study on the AI-native investment bank, that shared base lets the team prototype new capabilities in Claude Code and push them to production almost overnight. The Claude Agent SDK is a collection of tools that helps developers build agents on top of Claude Code. OffDeal's production agent, Archie, is a single general-purpose agent built on it, and it took the place of more than 12 independent agentic workflows.